**Respond in all channels, turned off, in shared Grid channels**

**Respond in all channels** is a Claude Tag setting on the organization's **Slack** page. When it is off, it affects channels shared across Slack Enterprise Grid workspaces that all belong to one Claude organization: a mention of `@Claude` there can receive a notice that Claude is off in place of a reply. That can happen even where the workspace's or the channel's own enable switch is on.